A museum's web officer has a design plan for an exhibition page, with palette, fonts and layout chosen. She suspects the same plan would suit any museum, and asks how that can be tested before the build starts.

The second pass of the frontend-design skill's process (anthropics/claude-plugins-official) is this test. Claude is told to review its plan against the brief before building and to look for parts that read like the generic default it would produce for any similar page. The method is to work through a similar prompt and see whether it arrives somewhere similar.

Any part that proves to be a default, rather than a choice made for this specific brief, gets revised, and Claude should say what it changed and why. Code is written only after the plan's relative uniqueness is confirmed, and it follows the revised plan.